**If I pick a newer model like `claude-opus-5-6` for my agent, do tool permission policies count as generally available there?**

They don't. Permission policies in Claude Managed Agents, which control which agent toolset, MCP and custom tool calls can run, are in beta on every model. Choosing `claude-opus-5-6` over, say, `claude-sonnet-4-6` makes no difference to that status.

Within the Managed Agents API they are always on, so there is nothing to activate. What you choose is the policy itself: `auto`, `always_ask` or `always_allow`. In the API, the agent toolset and custom tools default to `always_allow` and MCP toolsets default to `always_ask`. Amazon Bedrock applies different defaults to agent toolsets and MCP toolsets sent without a policy.